The Sigma connector for Claude, which lets users explore, search, and query Sigma data from the Claude interface, provides ten tools. Its Claude marketplace listing gives them in this order:

```
begin_session
describe
list_documents
query
search
screenshot
list_resources
read_resource
call_agent
build_workbook
```

The list opens with `begin_session` and closes with `build_workbook`.